Delete markers are showing up on objects under `slab/`, and the on-call engineer for a ticket-resale app fears that one of Anthropic's roles is wiping files for good.

The bucket serves customer-owned storage on Amazon S3, part of Enterprise Frontier Safeguards (EFS, in beta) on Claude Platform. Adding delete markers is permitted work for the IAM role ending in `maintenance`, and that role never removes an object version.

The `maintenance` role reads and writes objects under `slab/`, `media/` and `slab-manifest/` and adds delete markers to them. It reads the inventory reports under `inventory/` and the bucket's configuration. It lists `slab/`, `media/`, `slab-manifest/` and `inventory/`, and it can list unfinished multipart uploads anywhere in the bucket. On the bucket's KMS key it has `kms:GenerateDataKey` and `kms:Decrypt`.